A developer who gets Claude API access through your gateway asks to use one of Anthropic's programs on your platform. Your organization responds by sending the developer, who counts as your end customer, a link to the Verification Portal. This is one of the paths associated with Claude API user profiles, and an example of a program that prompts it is the Cyber Verification Program.